**Q: My `read` loop wants exactly one small record per line. Which `ant` flags give me that for streamed Managed Agents session events?**

Pair `--format jsonl` with a `--transform`. The format flag emits each event as a single line of JSON, and the transform, a GJSON path, reshapes the event into three fields:

```sh
ant beta:sessions:events stream --session-id "$SID" \
  --transform '{type,text:content.#(type=="text").text,err:error.message}' --format jsonl
```

`type` is the event type, `text` comes from the content entry whose `type` is `text`, and `err` comes from `error.message`. With a line stored in `$event`, `jq` reads each field:

```sh
jq -r .type <<<"$event"
jq -r '.text // empty' <<<"$event"
jq -r '.err // "unknown"' <<<"$event"
```

The `//` fallbacks cover events that have no text or no error message. The full interactive loop built on this needs `ant` 2.14.1 or later.